Before moving its recipe-planning agents to a different cloud, a meal-kit company drew up a checklist: credentials, model names, a smoke test that watches for errors. The list misses something. In self-hosted Claude Managed Agents, some features depend on the inference provider, the service that answers the server's model calls, and a missing feature doesn't always cause an error. A clean smoke test proves little.

The `inference.provider` value names the provider:

- `anthropic`, meaning the Claude API
- `bedrock`
- `vertex`
- `foundry`
- `gateway`, the company's own model gateway, which also has a `format` setting

Web tools, inference regions, model fallback, fast mode and async tools all vary across these. The team should list what its agents rely on and confirm each item before choosing or switching. Support can differ by model and region as well, so the provider's own documentation belongs on the checklist too.